**Which permissions apply to a watched script**

The permission rules for the `Bash` tool in the TypeScript Agent SDK also govern scripts that are launched in the background so that Claude receives each stdout line as an event. A call like the one below is therefore handled under the rules that apply to Bash:

```typescript
const input: MonitorInput = {
  description: "Watch test output",
  timeout_ms: 300000,
  command: "tail -f test.log"
};
```

This applies when the call uses the `command` field of the built-in Claude Code tool named `Monitor`.